# skipWebFetchPreflight in Claude Desktop on 3P

`skipWebFetchPreflight` concerns the domain check that Web Fetch makes in Code sessions of Claude Desktop on 3P, the desktop app on a third-party inference provider. Web Fetch checks each domain with api.anthropic.com and refuses the fetch if it can't make that check. Admins who plan to block api.anthropic.com while winding down Claude Enterprise set `skipWebFetchPreflight` to `true` first. Organizations that use the Enterprise Admin Console should not block that host at all.